**Oversized images, plugin method errors and Claude Code settings**

The error code about image dimensions being too large is `image_dimensions_too_large`, which the Anthropic TypeScript SDK added on 2026-11-20 in release 1.12.0. The release before it, from 2026-11-19, gave the Admin API plugin methods an error called `sandbox_egress_restricted` and brought managed settings for Claude Code into the Admin API. That earlier release carried the number 1.11.0.